**Adding a second isolated Claude Code session**

With one Claude Code session already working in a git worktree (its own directory and branch), you can begin another without disturbing it. Open another terminal and repeat the launch command, choosing a name that differs from the first. A worktree called something like `bright-running-fox` comes from a launch where no name was given and Claude generated one. In both cases the flag is `--worktree`.

```bash
# terminal 1
claude --worktree feature-auth
# terminal 2, generated name
claude --worktree
```